**How long can I pause Claude Desktop updates?**

*I'm new to managing Claude Desktop on 3P. We'd like to roll out versions on our own schedule. Is there a way to hold updates, and does the hold expire after a few days?*

Use the managed-configuration key `disableAutoUpdates`, shown in the app as "Block auto-updates". It is a boolean that defaults to `false` and has been supported since version 1.2581.0. Set it to `true` and Claude Desktop stops fetching updates entirely.

The block doesn't expire, because it has no time limit. That puts the work on you: with `disableAutoUpdates` on, administrators have to push each new version to devices themselves.